Asking "what to reorder" or "що закінчується" is how a Horoshop (Хорошоп) seller can get a purchase list built from recent orders and present stock levels, along with the products that are running low, sold out or not selling. This task belongs to control-stock, one of the skills listed in the Claude marketplace plugin Store Manager for Horoshop by MakeBox.